Geometry-derived hours, rung 3 on the ladder that ranks sources of machine time, need a geometry estimate to exist first. Without one the rung is missing, and the internal sheet records both that the design step did not run and the reason. An estimator can type the estimate, or step 7 of the `rfq-to-quote` skill can supply it, and the contract it follows is `shared/contracts/geometry-estimate.md`. This is how the `quote-build` skill in Anthropic's Claude for Manufacturing plugin handles the input in its hours step.